**Self-test: tokenizers and responsiveness on Claude Platform**

**1. A prompt measures 10,000 tokens on a Claude model older than Claude 4.7 that uses the earlier tokenizer. About how many should you expect on Claude Mythos Preview?**
About 13,000. Claude Mythos Preview shares a newer tokenizer with Claude 4.7 and later models, and identical text comes out at approximately 30 percent more tokens with it. The figure is an estimate, not an exact count.

**2. If large tokens are efficient, why do language models have small ones?**
Tokens are a model's smallest individual units, and their size involves a trade-off. Larger ones raise data efficiency in inference and pretraining, which is why they are used when possible. Smaller ones let the model handle words that are uncommon or that it has never seen.

**3. Name three properties of a language model that the tokenization method can affect.**
Performance, vocabulary size, and the ability to handle out-of-vocabulary words.

**4. Two builds of a live tutoring chatbot differ in time to first token (TTFT). Which feels more responsive, and why?**
The build with the lower TTFT. The metric covers the time from receiving a prompt to generating the first output token, so a lower value means the model can start its response faster, giving a more seamless and engaging experience.

**5. For which kinds of software is TTFT particularly relevant?**
Interactive applications, chatbots, and real-time systems, where users expect quick initial feedback. In those settings it is an important indicator of the model's responsiveness.